**I've written several Claude Code hook scripts and don't want to edit each one to add logging. Is there a wrapper pattern?**

Anthropic's December 11, 2025 article on configuring Claude Code hooks gives an example bash script for this, `log-wrapper.sh`. Hooks receive JSON about the triggering event on stdin. The wrapper captures that input in a variable with `INPUT=$(cat)`, writes the timestamp, event name and tool name to `~/.claude/hooks.log`, and then pipes the input to your actual tool, which it receives as its first argument.

```bash
#!/bin/bash
LOG=~/.claude/hooks.log
INPUT=$(cat)

TOOL=$(echo "$INPUT" |
 jq -r '.tool_name // "n/a"')
EVENT=$(echo "$INPUT" | jq -r '.hook_event_name // "n/a"')

echo "=== $(date) | $EVENT | $TOOL ===" >> "$LOG"

echo "$INPUT" | "$1"
CODE=$?

echo "Exit: $CODE" >> "$LOG"
exit $CODE
```

The line `echo "$INPUT" | "$1"` is the hand-off to the real command.